**Questions teams ask before adopting Voyage AI embeddings**

*Can we get embeddings from Anthropic directly?*
No. Anthropic does not offer an embedding model. Claude Platform's embeddings guide covers Voyage AI by MongoDB as one provider, and it advises assessing several vendors to find the best fit for your use case. An embedding is a vector of numbers that represents a text, so that similar meanings can be compared.

*Which languages are we limited to?*
Voyage AI has an official Python package called `voyageai` and an official TypeScript client. You can also skip both and send HTTP requests to the Atlas Embedding and Reranking API.

*Our backend is TypeScript. Is there anything to configure?*
There is one setting when your key is a model API key created in MongoDB Atlas: the TypeScript client's `environment` option has to be set to `https://ai.mongodb.com/v1`. The MongoDB documentation describes it under "TypeScript client".

*We signed up on the Voyage AI platform and got our key there. Do the Atlas instructions apply?*
They are written for model API keys from Atlas. If your key was issued by the Voyage AI platform, follow the MongoDB documentation's guide titled "Migrate your applications to use the Atlas Embedding and Reranking API".

*Can we get the models through AWS?*
Yes. Voyage AI models are offered on AWS Marketplace, where they appear under MongoDB's seller profile. Instructions are in the MongoDB documentation under "Deploy Voyage AI models using AWS Marketplace".

*Where is the full HTTP reference?*
The "Create text embeddings" page of the Atlas Embedding and Reranking API documentation lists the complete request and response.